**How to Prepare Classroom Material with the Oak National Academy Connector for Claude**

The Oak National Academy connector gives Claude access to Oak's teaching resources for England's national curriculum. These steps follow the guidance on its Claude marketplace listing.

1. **Connect Oak.** Use the "Add to Claude" link on the listing. With the connection in place, thousands of sequenced curricula and resources across 17 subjects and Key Stages 1 to 4 (the curriculum phases Oak covers) become available for Claude to draw on.

2. **Ask for the kind of content you need.** The material includes keywords, common misconceptions, prior knowledge requirements, high-quality explanations, quiz questions, cross-phase topics and more. You might ask for the misconceptions tied to a topic, or for quiz questions to close a lesson.

3. **Do not assume every answer used Oak.** The listing cautions that although Claude can draw on Oak's content, it will not always do so.

4. **Check the result yourself.** Claude's outputs are AI-generated and are not endorsed by Oak. The listing addresses teachers directly: "You are the expert and know your pupils best." As with all resources, check carefully that what you create suits your pupils and your context.

5. **Adapt it and credit Oak.** Every Oak resource is free to use and adapt for your pupils. Oak content is licensed under the Open Government Licence v3.0, and it requires attribution to Oak, so include that credit when you use it.